**Q: I switched VPNs while my interactive Claude Code session was connected to Remote Control, and a few minutes later it disconnected with a reason about something refusing it. What happened?**

Something between your machine and Anthropic's servers probably started answering with HTTP 403, which can happen after a VPN or network change. Once an interactive Remote Control session is connected, Claude Code handles those refusals by retrying for up to three minutes. If they continue past that point, Claude Code disconnects.

Read the disconnect reason, because it names what refused. It points either to a network edge or to a proxy, VPN, or firewall on your own network, which tells you where to look.